**Failed `claude purge` on Claude Code versions before v2.1.339**

`claude purge` deletes Claude Code's local state for a project and prints `Couldn't delete` with the items it failed to remove. If the failed run happened on a version before v2.1.339, rerunning the command is only part of the fix. Besides addressing each listed item and running the command again, manually delete any paths in the `Couldn't delete` list that are inside one of these directories:

* `~/.claude/projects/`
* `~/.claude/tasks/`
* `~/.claude/debug/`
* `~/.claude/file-history/`